**Once a key is registered, are KMS permissions still needed?**

*I figured registration on Claude Platform on AWS settled the KMS side, so anyone with `UpdateWorkspace` could attach the key afterwards. Correct?*

Not on its own. Registration records the AWS KMS key ARN as a customer-managed encryption key (CMEK) for your organization. Attaching that registered key to a workspace is a workspace operation, and the principal doing it needs two sets of permissions:

- The workspace action, `CreateWorkspace` or `UpdateWorkspace`.
- `kms:DescribeKey`, `kms:Encrypt`, and `kms:Decrypt` on that key.

Add all three `kms:` permissions for the specific key to the principal that already holds `UpdateWorkspace`.